A machinist checking an estimate for a plate with bevelled edges wants to know which tool size was used to work out the feed on those edges, since only part of the cutter does the work there.

The quote-build skill in Anthropic's Claude for Manufacturing plugin has a specific rule for this, rule 7.7. Chamfers and small features use the effective cutting diameter or the plant's fixed feed, never the tool's nominal diameter.

The chamfer rule holds whichever method produced the hours. It applies in the CAM path, which times toolpaths in Fusion, and in the feature path, which calculates cut time from surface speed, chip load and tool diameter. A feed taken at nominal diameter also appears among the drivers the skill names when two time sources disagree.